**How to stop a Claude Enterprise MCP tunnel stack on Kubernetes**

Stopping the tunnel stack, the software that serves the tunnel from your cluster, is the second step of removing an MCP tunnel in Claude Enterprise. Begin only after an Owner has gone to **Organization settings > Connectors** in claude.ai and removed every custom connector that points at the tunnel domain.

The commands assume the install is called `mcp-tunnel`. Substitute the real install name if it differs, and use that install's cluster context.

For Helm, scale the deployment to zero, wait up to 330 seconds for the gateway pods to be deleted, and uninstall the release:

```bash
kubectl -n mcp-tunnel scale deployment/mcp-tunnel --replicas=0
kubectl -n mcp-tunnel wait --for=delete pod --timeout=330s \
  -l app.kubernetes.io/instance=mcp-tunnel,app.kubernetes.io/component=gateway &&
  helm uninstall mcp-tunnel -n mcp-tunnel
```

The `&&` means the uninstall runs only when the wait succeeds. Should the wait time out, look for a stuck pod with `kubectl -n mcp-tunnel get pods` before trying the commands again.

Argo CD and `kubectl apply` installs, Kustomize included, use the Helm instructions unless they have their own, and here they do. Both drop `helm uninstall` along with the `&&` in front of it:

```bash
kubectl -n mcp-tunnel scale deployment/mcp-tunnel --replicas=0
kubectl -n mcp-tunnel wait --for=delete pod --timeout=330s \
  -l app.kubernetes.io/instance=mcp-tunnel,app.kubernetes.io/component=gateway
```

With Argo CD, switch off automated sync before running these, and delete the install's Application after the pods have gone. With `kubectl apply`, wait for the pods to go and then delete from the cluster the resources in the install's manifests. Repeat for every install of the tunnel.